Buttons in a Zoom Team Chat chatbot card are defined with the `actions` component, whose items are clickable and trigger webhooks. The Zoom plugin's message card reference gives two limits for them: a message can contain at most 5 buttons, and the text on each button is limited to 40 characters. The component below uses two of the five allowed buttons, each with a label well under the character limit.

```javascript
{
  "type": "actions",
  "items": [
    { "text": "Approve", "value": "approve", "style": "Primary" },
    { "text": "Reject", "value": "reject", "style": "Danger" }
  ]
}
```